**Which account should an automated browser sign in with?**

Ideally none: start from a new browser profile with no stored credentials. If the job only works after a login, such as reading order history on a supplier's site, create an account just for this purpose and give it low privileges. A person should still approve every account-changing action. This setup limits the harm from instructions hidden in page content, because Claude is kept apart from sensitive data and actions. It is the recommended practice for the browser use tool (`browser_toolset_20260801`) in the Claude API.